A real-estate valuation agent on Claude Fable 5.2 sends a one-turn nudge after each comparable-sales lookup. Its developer wants to attach a neighborhood map to the nudge and mark it as the end of the cached prefix, since it is the last message in the request.

Neither is possible with a turn-scoped system message, the Claude API's one-turn reminder (beta `mid-conversation-system-clear-at-2026-08-21`):

```json
{"role": "system", "clear_at": "next_user_message", "content": "Ignore sales older than two years."}
```

This kind of message carries `text` content only, so the map cannot go inside it. It also takes no `cache_control` marker. The prompt-cache breakpoint belongs on the user turn just before the reminder, which in this agent is the message holding the lookup's `tool_result`. The developer moves `cache_control` there and keeps the reminder as plain text.